Two engineers at a sports ticketing startup disagree. One says that a French- and German-speaking event assistant built on Claude Managed Agents is covered on Google Cloud, and the other says that only the Messages API is listed there. Each is thinking of a different offering, because Google Cloud has two.

| Offering | APIs listed for multilingual support | Models |
| --- | --- | --- |
| Claude Models on Google Cloud (Anthropic managed) | Messages API, Managed Agents | All |
| Claude Models on Google Cloud (Google managed) | Messages API | All |

Multilingual support means Claude working in languages other than English, and its status is stable on both offerings. For an assistant on Managed Agents, the Anthropic managed offering is the one that lists that API. If the assistant only sends Messages API requests, either offering covers French and German with any Claude model.